**Is the Claude Managed Agents session budget a token allowance? And can I promise my team it will never be exceeded by even a cent?**

It's measured in money, and an exact promise isn't safe. The optional `budget` (`Budget` in C# and Go) is a hard ceiling on list cost: everything the session consumes, priced at public list rates. Once the running total reaches `max_list_cost`, whose `amount` is a string of US cents (`"500"` is $5), the session issues no new model requests. Enforcement happens between model requests, though. The request that crosses the cap completes first, so the final list cost can land a fraction past it. Managed Agents is in beta, and the budget must be attached when the session is created.